Technology and security leaders who want to understand what running Claude safely at enterprise scale requires are the audience for a set of live briefings that Anthropic offers in webinar form. The sessions address executives along with the leaders working beside them. Anthropic calls the series "Claude in Production: Executive Briefings."